Contact details buried in a sales message can come back from Claude as a Pydantic model instance instead of raw text. Declare `name`, `email` and `plan_interest` as `str` and `demo_requested` as `bool` on a `BaseModel` subclass, hand that class over as `output_format`, and take the result from `parsed_output`. The call that ties these steps together is `client.messages.parse()`, which Anthropic recommends for JSON outputs (schema-following responses) in its Python SDK.

```python
from pydantic import BaseModel
# ...

class ContactInfo(BaseModel):
    name: str
    email: str
    plan_interest: str
    demo_requested: bool

client = Anthropic()
email_text = "John Smith (john@example.com) wants a demo of the Enterprise plan."

response = client.messages.parse(
    model="claude-opus-5-6",
    max_tokens=1024,
    messages=[{"role": "user", "content": "Extract the key information from this email: " + email_text}],
    output_format=ContactInfo,
)
contact = response.parsed_output
```